With a URL and a gateway token in hand, a developer at a camera-rental marketplace sits beside the Owner to connect a prompt-vetting service to Claude. The first dialog box has a single field, and there is nowhere to put the token.

The header fields appear later in Inference hooks setup, which links a Claude Enterprise organization to its AI security server, the endpoint that returns allow or deny verdicts:

1. Click **Configure** to open **Set up endpoint**, enter the `https://` **Endpoint URL**, and click **Next** to save.
2. Copy and securely store the webhook signing secret, which is revealed once.
3. Click **Next** again. The endpoint dialog box reopens with **Custom request headers** and **Test connection**.
4. Enter the token as a header, test, and click **Save** to store it.

From the moment an endpoint is saved, the button reads **Edit** in place of **Configure**.